In the Claude for Small Business plugin, /monday-brief does more than report figures from connected tools. After reading them and writing a section for each, Claude ranks what most needs the owner and produces a short list of things to act on first. Every item comes with the reason it made the list. The finished one-page brief is ready each Monday morning if the user puts it on a schedule.